**Worked example: three listeners in a Zoom Video SDK for Web session**

An app built on the Zoom Video SDK for Web needs to show shared screens, print chat messages and log the recording status. Each feature pairs methods that the app calls with an event that it receives through `client.on()`. The code follows the video-sdk/web skill of the Zoom plugin in Anthropic's knowledge-work-plugins repository, and `stream` is the media stream from `client.getMediaStream()`.

A presenter begins with `stream.startShareScreen(canvas)` and finishes with `stream.stopShareScreen()`. Viewers react to `active-share-change`, opening the view when the state is `'Active'` and closing it otherwise:

```javascript
client.on('active-share-change', async (payload) => {
  if (payload.state === 'Active') {
    await stream.startShareView(canvas, payload.userId);
  } else {
    await stream.stopShareView();
  }
});
```

Messages go out through the chat client, either to everyone or privately to one user ID. They come in on `chat-on-message`, which supplies the sender's name and the text:

```javascript
const chatClient = client.getChatClient();
await chatClient.send('Hello, everyone!');
await chatClient.sendToUser(userId, 'Private message');

client.on('chat-on-message', (payload) => {
  console.log(`${payload.sender.name}: ${payload.message}`);
});
```

Cloud recording is host only. Its start and stop methods belong to the recording client, and `recording-change` delivers the status as `payload.state`:

```javascript
const recordingClient = client.getRecordingClient();
await recordingClient.startCloudRecording();
await recordingClient.stopCloudRecording();

client.on('recording-change', (payload) => {
  console.log('Recording status:', payload.state);
});
```

Two of the three events, `active-share-change` and `recording-change`, report through a `state` field, while the chat event is read through `sender.name` and `message`.